A marketing coordinator at a regional furniture retailer works in Claude Cowork and has heard there is an add-on that digs up a company's scattered tone-of-voice material. She wants to know who made it, where its files are kept, and what to type to start it.

What she is after is the discover-brand skill, one part of the Brand Voice plugin. Tribe AI built Brand Voice as a plugin for Claude Cowork, as a Cowork launch partner. Its files sit in the `partner-built/brand-voice` folder of the anthropics/knowledge-work-plugins repository on GitHub. To start the plugin's brand discovery feature, she enters this slash command:

```
/brand-voice:discover-brand
```